A product manager named Tomás finds that his morning Slack summary is too long, and he wants tomorrow's to be shorter. The summary comes from the daily-brief quickstart in `anthropics/claude-quickstarts`, a scheduled agent on Claude Managed Agents. He wonders where the setting lives and whether the agent could change it for him.

The agent cannot edit its preferences file. Preferences live in a store that the agent reads but cannot change, so the edit is up to Tomás. He has two ways to make it: change the file in the Console, or use the script `scripts/seed-preferences.sh`. Because the agent reads the file at the start of every run, the next run follows the change. If Tomás lowers the limit under the Length heading this afternoon, the next weekday brief is written under the new limit.